**Q: Is the company name mandatory for `ic-memo` in Anthropic's private-equity plugin? I assume it just fails without one.**

No, the command covers that case. In the anthropics/financial-services repository, the `ic-memo` slash command, which drafts an investment committee memo, declares a company name as its argument in the file's front matter:

```
---
description: Draft an investment committee memo
argument-hint: "[company name]"
---
```

The body then gives Claude two paths: "If a company name is provided, use it. Otherwise ask the user for the target and available materials." When you supply a name, Claude is told to work with that company. When you leave it out, the instruction is to ask you two things: which company is the target, and what materials you have available.